Two colleagues lose their vault session at the same moment. Mei's Claude Code quickly reports `Your apiKeyHelper script is failing`. Oskar's keeps retrying and finally shows a generic `401` authentication error, which sends him looking at the wrong thing.

The difference is the version. `apiKeyHelper` is the setting whose command supplies Claude Code's API key. When that script fails, current Claude Code re-runs it and retries the request up to two more times, so the failure surfaces within three attempts and names the script. Oskar is on a release before v2.1.208. Those versions spent the full retry budget resending the request with a placeholder credential, then reported the generic `401` instead of the script failure. On v2.1.208 or later, Oskar would see the message Mei saw.